# Troubleshooting: Cost per Ticket Rose After a Claude Model Upgrade

**Symptom.** You moved an agent on the Claude API to a newer model and left the prompt unchanged. Each task now costs more, and accuracy has not improved.

**Likely cause.** The prompt contains over-specific instructions that were added to compensate for the older model. Typical examples are "verify twice," "be maximally thorough," a mandatory step-by-step procedure, and a hand-rolled reasoning scratchpad. The newer model takes such text literally and responds with more tool rounds and more writing, all of it billed and none of it raising accuracy.

**Measured evidence.** Anthropic observed this on a support-desk evaluation. In the migration from Claude Opus 4.8 to Claude Opus 5, prompts written for Opus 4.8 cost more per ticket on Opus 5 while accuracy stayed the same. Taking out "verify twice" lowered Claude Opus 5's cost per ticket, and taking out "be maximally thorough" lowered it by nearly as much.

**Fix.** In Claude Code, run the audit command from the bundled Claude API skill, which reads your prompts and request code and reports text written for another model:

```text
/claude-api prompt-audit
```

**Results from the same evaluation.** After the audit, Claude Opus 5 was cheaper than it had been with the unaudited prompts and was also more accurate, by a margin outside the noise. A second migration, from Claude Sonnet 4.6 to Claude Sonnet 5, showed a different mix: the audit reduced the cost per ticket, and accuracy held level.